**Q: I'm trying to match my task to one of the 4Ds and it seems to fit three. Am I doing it wrong?**

No, that is normal. Most real tasks involve more than one competency of the 4D Framework for AI Fluency, taught in Claude Academy's AI Fluency for Builders course. The four are Delegation, Description, Discernment, and Diligence.

Take a bug fix done with AI's help. Choosing whether AI handles it is Delegation. Explaining what you need is Description. Evaluating the proposed fix before applying it is Discernment. Testing it and being accountable for shipping it is Diligence. When the course has you pick a task to try with AI, it asks which competencies apply, in the plural, for this reason.